# How to Approach AI in a Nonprofit, According to RAINN's CTO

William Bondurant is CTO of RAINN, the Rape, Abuse & Incest National Network, which supports survivors of sexual violence. When Anthropic asked what he would tell other nonprofit leaders considering AI for mission-critical work, he offered two pieces of advice. Each can be read alongside RAINN's own practice.

## First: present AI as automation for your staff

Bondurant warned leaders not to let headlines convince them that AI is just about cutting headcount. Approach it that way internally, he said, and "you'll lose your team." He recommended treating it as automation that frees people to do more of what they are trained to do.

At RAINN this shows up in two places he described:

- **Administrative work.** The communications team uses Claude connectors to speed up everything from presentations to creative briefs. Bondurant said he has stopped scheduling his own meetings because Cowork handles it.
- **Growth in channels.** Adding a channel like Signal or WhatsApp means more contacts coming in, which means support specialist staffing has to scale appropriately. He credited solutions like Claude Code with letting RAINN expand its technology quickly while staying cost efficient, so that contact agents can scale as its reach widens. He counts each technical efficiency as capacity that can go back into people.

## Second: check platforms against your confidentiality requirements

His other recommendation was to take encryption and confidentiality requirements seriously when picking platforms, because the technology has to be aligned with the mission. RAINN's answer was to go with platforms "where the privacy story is end-to-end." He attached a warning: "If you skip that step, the rest of what you build doesn't matter."